`AUTHRET_NETWORKISSUE` and `MEETING_FAIL_NETWORK_ERR` are the two error codes that the Zoom plugin's Windows Meeting SDK guide ties to network and firewall problems, along with timeouts during initialization. The guide lists the firewall rules that the SDK requires. Outbound HTTPS on port 443 must be allowed to `*.zoom.us`, and to `*.zoomgov.com` for government. UDP ports 8801-8810 must be allowed for media. The app must not sit behind a proxy that requires authentication, unless the proxy is configured.